Claude Tag makes work with Claude visible to a whole Slack channel. When one person tags Claude in a channel, everyone in that channel can see the exchange and can join it. This sets Claude Tag apart from a chat with Claude on your own, because here Claude is a member of the channel that the team shares.